Dictation and voice mode are two separate Claude features. Dictation, in Claude for iOS and Android, changes speech into text so that a written prompt can be sent, and Claude replies in text. Voice mode is a full spoken conversation: the user talks to Claude, Claude talks back, and it can use the user's connected tools.